Artifacts do not outlast the conversation that contains them when a Claude Enterprise chat expires: the chat and its artifacts are removed together, with no way to restore them. Chats located inside projects are among those deleted at the end of their retention period. This is the chat deletion behavior of custom data retention controls, where custom project periods take precedence over custom chat periods.